A nonprofit's administrator keeps staff records in spreadsheets and a handbook document. She wonders whether Anthropic's HR Plugin, a people operations plugin for Cowork that also works in Claude Code, is useless until she buys HR software. It is not: every command and skill works standalone, without integrations. MCP connectors add to each task as follows:

| Task | Standalone | With connectors |
|---|---|---|
| Draft offers | Provide details manually | HRIS, ATS for auto-fill |
| Onboarding checklists | Describe the process | HRIS, knowledge base for templates |
| Performance reviews | Manual input | HRIS for review history |
| Policy lookup | Paste handbook content | Knowledge base |
| Comp analysis | Upload CSV, describe bands | Compensation data MCP |
| People reports | Upload data | HRIS for live data |

She can therefore start today by typing details, pasting handbook text and uploading a CSV.